**How to get phone notifications from Claude Code Remote Control**

Remote Control links the Claude mobile app or claude.ai/code to a Claude Code session on your machine, on Pro, Max, Ultra, Team, and Enterprise plans. While it is active, Claude can send push notifications to your phone. One can arrive when a long-running task finishes, and one can arrive when Claude needs you to decide something.

Keep feature-flag fetching on, then do the following:

1. Download the Claude app for iOS or Android.
2. Sign in using the account and organization you use for Claude Code in the terminal. Both must match.
3. Accept the operating system's notification permission prompt.
4. Run `/config` in your terminal and enable the push options you want.

`/config` offers two options, and you can enable one or both:

| Option | What it sends |
| :- | :- |
| **Push when Claude decides** | Proactive notifications |
| **Push when actions required** | Notifications for permission prompts and questions |

You can also ask for a push in the prompt itself:

```
notify me when the tests finish
```

When you try the setup, take your hands off the keyboard. Claude Code skips mobile push notifications while you type in the connected terminal, so a test run during active typing can look like a failure even though everything is configured correctly.